Endpoint specifications with retry and error handling, an end-to-end walkthrough of the implementation, and identification of the right integration path are what a developer is told to expect after asking Claude to help build a SumUp payment integration. That claim comes from the Claude plugin marketplace listing on claude.com, which attributes all three to the SumUp plugin.